A developer using extended thinking on a Claude 4 model through the Claude API reads a summary, not the complete thinking process, because summarizing is the default behavior for these models. The complete thinking comes back encrypted, and the place that holds it is the `signature` field of the `thinking` block. This default arrived on May 22, 2025, the launch day of Claude Opus 4 and Claude Sonnet 4.